**Turning an MCP server's tools on or off by default in Terraform**

Tools from an MCP server are enabled by default on an agent defined with the Anthropic Terraform provider's `anthropic_beta_agent` resource, because the controlling Boolean defaults to true when it is not specified. Setting it to false makes the default disabled. One behavior needs care: deleting the line from the configuration leaves the current value in place, although a later edit or move of the list entry can reset that value. The attribute in question is `tools.mcp_toolset.default_config.enabled`.

```terraform
tools = [{
  mcp_toolset = {
    mcp_server_name = "my_server"
    default_config  = { enabled = false }
  }
}]
```